The `/v1/organizations/me` endpoint of the Claude Admin API returns the organization that the calling credential belongs to. Its JSON response has three fields: `id`, `type` (with the value `"organization"`), and `name`. The Python SDK exposes the endpoint as `client.organization.retrieve()`:

```python
client = anthropic.Anthropic()

organization = client.organization.retrieve()

print(f"id: {organization.id}")
print(f"name: {organization.name}")
```

Both Claude Console and Claude Enterprise organizations can call this organization info endpoint.